`client.beta.sessions.update(session.id)` in the Python SDK, called with only a session ID, is a no-change update that resets the session's idle time on a self-hosted Claude Managed Agents server. Run as an administrator, this loop applies it to one agent's idle sessions and prints each session's ID and `updated_at`:

```python
client = Anthropic()

for session in client.beta.sessions.list(
    agent_id="agent_local_011CYm1BLqPXpQRk5khsSXrs", statuses=["idle"]
):
    print(session.id, client.beta.sessions.update(session.id).updated_at)
```